On-demand compaction and compaction at a token threshold place the `max_tokens` limit on different requests when the model is Claude Opus 5.6. In on-demand mode, the limit goes on the request that asks for the summary, and the application should handle the case where the summary is missing. In threshold mode, it goes on every request that turns compaction on; a lower limit there can yield a cut-off or missing summary without any error. Compaction is in beta, and the limit should be at least 16,000, or at least 64,000 with streaming at `xhigh` or `max` effort.